Checking the sent status of a Zoom event's emails and listing event email types are separate Zoom Events calls, each with its own pair of granular OAuth scopes. The Zoom plugin for Claude (anthropics/knowledge-work-plugins) files them under Emails in its scopes reference:

| Task | Granular scopes |
|---|---|
| List event emails sent status | `zoom_events:read:list_emails_status`, `zoom_events:read:list_emails_status:admin` |
| List event email types | `zoom_events:read:list_email_types`, `zoom_events:read:list_email_types:admin` |